**Is there an event stream I can watch for cases where Anthropic holds on to a record under its own encryption instead of our key?**

Yes, the Compliance API Activity Feed. With customer-managed encryption keys (CMEK), stored data is encrypted under your key, but Anthropic may preserve specific records under Anthropic-managed encryption in three narrow cases: a legal requirement to retain them, an exigent risk of serious harm, or a violation of Section D.4 of the Commercial Terms of Service (or equivalent terms in another applicable agreement with Anthropic). Every instance of preservation generates a corresponding event in that feed. The event carries a reason code conveying the purpose of the preservation, so it tells you both that a preservation happened and what it was for.